Noor leads a game studio's build team and wants her code to have the final say on certain events in Claude Code: once it has decided, neither the other installed mods nor Claude Code itself should act.

In a Claude Code mod, this is called answering an event. Hooks are functions that run on named events, and they form a chain in which `next` calls the following handler. A hook that returns a result and never calls `next` short-circuits that chain, so later mods and Claude Code's own behavior don't run:

```javascript
on('tool.call', { tool: 'Bash' }, async () => {
  return { deny: 'Bash is turned off in this project. Use the file tools.' }
})
```

The `deny` field here answers a `tool.call` event. Every event has its own result shape, so Noor checks the mods type declarations before answering a different one.